**Q: I'm new to this and don't have our DPA template handy. Will the privacy-legal interview race ahead while I look for it?**

It is designed to wait. The cold-start-interview skill of privacy-legal (anthropics/claude-for-legal) separates quick tap-through questions, such as controller vs. processor or regulatory footprint, from those needing typing or an upload. The second group includes the privacy policy, DPA (data processing agreement) template, reference PIA (privacy impact assessment), DPA negotiating positions and the systems list for DSARs (data subject access requests). For these, Claude is told to say "This one needs a typed answer — I'll wait" and not to move on until you respond.

For a seed document like your template, you can paste the contents, share a file path or URL, or say "skip for now." A skip gets flagged as a gap in your practice profile.